**Worked example: a workflow agent with a helper, a skill and a toolset**

Suppose a team wants one Claude Managed Agents agent whose workflow plans can use a second agent. With the Anthropic Terraform provider (public beta), both are `anthropic_beta_agent` resources:

```terraform
resource "anthropic_beta_agent" "helper" {
  model = { id = "claude-opus-5-5" }
  name  = "Helper"
}

resource "anthropic_beta_agent" "lead" {
  model = { id = "claude-opus-5-5" }
  name  = "Lead"
  multiagent = { multiagent_20261001 = { workflows = { enabled = {
    predefined_agents = [{
      agent = {
        id      = anthropic_beta_agent.helper.id
        version = anthropic_beta_agent.helper.version
      }
    }]
  } } } }
  skills = [{ anthropic = { skill_id = "xlsx" } }]
  tools  = [{ agent_toolset_20260401 = {} }]
}
```

The `predefined_agents` list names agents that a run's plan can use. Its `agent` block takes two optional attributes: the agent ID as the string `id`, and a numeric `version` that selects a specific agent version and cannot be lower than 1.

Here `version` is set to the helper's own `version`, which makes the lead follow new helper versions. Had it been left out, the reference would remain at whichever version was latest when the helper was added, and it would move to the latest when `id` or the entry's list position changed. Deleting the line afterwards keeps the current version.

In `skills`, the value "xlsx" is the identifier of an Anthropic skill, so it belongs in `skills.anthropic.skill_id`. A custom skill would go in `skills.custom.skill_id` and would be given by its tagged ID, which looks like "skill_01XJ5...".

The single `tools` entry uses `agent_toolset_20260401`. The other two blocks available for a `tools` entry are `custom` and `mcp_toolset`.